Some Zoom integrations must both make synchronous REST calls and react to asynchronous events, for example creating a meeting and then tracking when it starts. In the partner-built Zoom plugin for Claude, those two jobs belong to separate skills, `zoom-rest-api` and `zoom-webhooks`. Executable patterns for combining them appear in a reference of the plugin's general skill, published in Anthropic's knowledge-work-plugins GitHub repository under the title "Automatic Skill Chaining: REST API + Webhooks".